*Code reviewer here. Pull requests to our Claude-in-Slack config get applied automatically on merge. Which kinds of change deserve a second look?*

Three of them, and you should check for them before the sync reaches the Claude Tag API (beta, Claude Enterprise organizations only):

- **A different guest policy.** The guest policy sets what Claude does while a Slack guest is present, and changing it can end Claude's running sessions.
- **A stored `false` being cleared.** The value is then inherited, which can turn Claude on.
- **A `restrict` guest policy being cleared.** Claude may then answer while a Slack guest is in the channel.

A sync clears whatever the configuration doesn't declare, so the last two can come from a deleted line as easily as from an edited one.